An insurance software vendor prototyped a claims-intake agent on the Claude API and is moving it to Amazon Bedrock. The agent remembers adjusters' preferences between sessions, and its prompt tells it to open a folder of notes. The developer wants to know what carries over.

The feature involved is the Claude Managed Agents memory store, a persistent collection of text documents, available in beta on Amazon Bedrock with two differences. First, memory store requests on Bedrock use the `managed-agents-2026-04-01` beta header, and `agent-memory-2026-07-22`, the value used on the Claude API, should not be sent. Second, no directory is mounted in the sandbox. The agent reaches a store through memory tools that the service runs.

For the migration, he changes the header on store calls, drops the prompt wording about a folder, and follows AWS's documentation to set the memory tools up.